# Planning before generating: how Claude designs a test input

A synthetic test case is a set of invented values for the placeholders in a prompt template. The Claude Cookbook recipe "Generate synthetic test data for your prompt template", written in Python for the Claude API with `claude-sonnet-5-5`, has Claude plan before it writes those values. The first request, made through the recipe's `get_test_data` helper, supplies neither a plan nor examples:

```python
planning_text = None
USER_EXAMPLES = []
result = get_test_data(prompt_template, USER_EXAMPLES, planning_text)
```

Both the plan and the values therefore come from Claude alone.

The plan, returned in `<planning>` tags, has two parts. It states what the template's author is trying to achieve, and it then takes the variables one at a time, considering who provides each value in production along with its likely length, format and tone. For a support bot template with the variables `DOCUMENTS` and `QUESTION`, the sample run treated them very differently. `DOCUMENTS` would come from the company and run to several hundred words of policy text, whereas `QUESTION` would be typed by a customer, casually, in one to a few sentences.

The sample plan also set a difficulty level. It held that a good question requires facts from several policy sections and includes a wrinkle, which separates careful reading from keyword matching. The resulting customer wanted a refund for a defective blender bought on clearance and asked who covers return shipping, a request that involves both the clearance exception to returns and the warranty.

Once the plan exists as text, it can be changed. The recipe's next step is either to generate further cases or to edit the plan, for example by requesting numbered lines, lengthier and more detailed documents, or a different level of formality in the customer's query.